**Q: I'm a paralegal new to the IP Counsel plugin, and I can't tell whether docketing stuff counts as Workflow or Integrations. What's in each?**

Docketing appears in both, in different senses. In the profile map that `/ip-legal:customize` shows for the ip-legal plugin in Anthropic's claude-for-legal repository, Workflow covers matter workspaces (with their matter IDs and family IDs), the docket feed, and the invention intake form. Integrations covers the status and fallbacks of connected systems: the patent docket system, trademark office connectors, Slack and document storage. The docket feed is thus listed under Workflow, while the status of the patent docket system, and its fallback, is listed under Integrations.